**Do I need another API call to get the cost after a Managed Agents session hits its budget?**

*I'm reading the event stream and the session pauses at its spending cap. Should I then fetch the session to learn the final cost? I also tried listening on a child thread's stream and saw nothing about usage.*

No extra fetch is needed if you read the session stream at `GET /v1/sessions/{id}/events/stream`. Claude Managed Agents emits `session.usage`, a snapshot of cumulative usage and list cost, on that stream and in the events list at `GET /v1/sessions/{id}/events`. When the cap is reached, it arrives immediately before the `session.status_idle` event with `stop_reason: budget_reached`, so you already hold the final cost of the work that hit the cap.

Your child-thread listener saw nothing because child threads' own streams do not carry `session.usage`. Listen on the session stream instead.